**Is there a dedicated Python call for system messages?**

A scheduling assistant built on Claude Managed Agents (beta) may need to know which timezone its user is in. On a model that supports mid-conversation system messages, the Python application places that fact in an event of type `system.message` and submits it like any other session event:

```python
timezone_event = {
    "type": "system.message",
    "content": [
        {"type": "text", "text": "The user's current timezone is America/New_York."}
    ],
}
client.beta.sessions.events.send(session.id, events=[timezone_event])
```

No dedicated call is needed. The method is the general-purpose `client.beta.sessions.events.send`, given the session's ID and an `events` list.